**Do I need the API just to see who finished Claude Academy courses?**

*I assumed the only way to see course progress for our Claude Enterprise org was to write a script. True?*

No. If you only want to look at your organization's report, open **Org reports** in Claude Academy, Anthropic's site of courses on using Claude. That takes no code.

The Admin API's enrollments endpoint, which lists each member's record in each course, fits when the data has to feed something else. Typical cases are showing completed Claude Academy courses in your learning management system, matching completed courses with your own list of teams or departments, and recognizing members who earn a badge. The endpoint serves Claude Enterprise organizations without HIPAA readiness enabled.